Auto mode in Claude Code ignores certain allow rules, and version 2.1.327 widened that set. It now ignores more rules that run any package, along with path or version forms of rules it was already ignoring. The changelog gives one example of each kind:

```
Bash(pnpm dlx *)
/usr/bin/npm run:*
```

For commands matched by such rules, the safety check makes the decision.